Before an order is cancelled, the user sees a summary of the changes, and Claude requests confirmation before it proceeds. That is how the Claude marketplace listing describes one of the actions that go beyond reading account data; the others are recording fulfillments, updating orders and creating sales orders. All of them are available to Claude through the Pipe17 connector, which works on the user's Pipe17 account.